AJ Yawn, Armanino's Partner in Charge for Product and Innovation, recalled that Claude immediately stood out when the accounting firm looked at all of the models available on Amazon Bedrock. He singled out the Claude 3 model family, saying its models "felt like the first AI models that allow you to communicate like a human." The remark appears in Anthropic's customer case study on Armanino.